To batch invite contacts with the Zoom Windows Meeting SDK, a developer starts from the auth service rather than the meeting service. As laid out in the singleton hierarchy guide of the partner-built Zoom plugin (Anthropic's knowledge-work-plugins repository), the walk goes from `IAuthService` to `INotificationServiceHelper`, on to `IPresenceHelper`, and ends at `IBatchRequestContactHelper`. The other branch under `IAuthService` is short: it stops at Level 2 with the leaf interface `IDirectShareServiceHelper`.